**If agents draft the risk commentary, doesn't that mean nobody reviews it and nobody can tell where an explanation came from?**

Anthropic's guide "The AI investment firm" states a different outcome for using agents in middle-office risk management. Risk managers review the drafted commentary before they sign off, so the agent supplies a draft and the sign-off stays with a person. The guide also says that risk managers can trace each explanation to the data as it stood that morning. In the daily commentary use case that the guide describes, the agent reads positions, sensitivities and market data each morning and logs the reasoning behind everything it produces.